The `aia-generation` skill in Anthropic's claude-for-legal repository gives Claude three instructions for an AI system that receives a high-risk or equivalent classification. Claude flags the classification in the assessment, citing the specific provision and regime. It notes that the AI impact assessment documents the internal review but does not substitute for any formal conformity assessment the regime requires. It also recommends external legal review before deployment in the affected jurisdiction.